**If I configure a forward proxy for the Claude Enterprise MCP tunnel stack, will traffic to our internal MCP servers get routed through it as well? Ours doesn't decrypt anything.**

It won't. Only the stack's connections to Anthropic use the forward proxy: `tunnel-client` to `elm.relay.anthropic.com` and `maple.relay.anthropic.com`, and `setup` to `api.anthropic.com`. Traffic from `mcp-proxy`, the stack's own proxy, to your MCP servers isn't among them.

A proxy that doesn't intercept TLS still needs attention. For any forward proxy, ask your network team to allow the stack's connections to Anthropic, and ask for no time or size limit on the tunnel client's connections. The extra settings for headers and inspection matter only when the proxy intercepts TLS.